**I enabled the sandbox in my SSH host's managed settings, so Claude Code can't run there without it. Or can it?**

It can. Where your Claude Desktop policy has no sandbox of its own, Claude Desktop 4.16336.0 or later can report that the sandbox turned on by the host's managed settings isn't running, but the report doesn't stop anything. The session continues, and shell commands run outside the sandbox. Turning the sandbox on and requiring it are separate steps. To keep Claude Code from starting in that situation, set `sandbox.failIfUnavailable` to `true` in the host's managed settings.